Rapid prototyping and feature flagging are offered as the way to eliminate most open decisions in a decision-constrained engineering organization. Where those two tools, along with AI discovery and clear automatable interfaces, don't suffice, the remaining step is to escalate quickly. Both topics are covered by Imprint CTO Will Larson in the webinar "How to Roadmap with Decisions Rather Than Dates."